A backend developer at a startup lives in the terminal, a teammate prefers JetBrains, and a third engineer uses VS Code and sometimes checks work from her phone. They want one coding assistant that none of them has to change habits for.

Claude Code, Anthropic's product for writing, debugging, and shipping code, comes in four forms: a terminal tool, a desktop app, a web interface, and a mobile app. It also has integrations for GitHub and for popular IDEs (code editing environments) like VS Code and JetBrains. The backend developer can use the terminal tool, the other two can use their editor integrations, and the mobile app covers time away from a desk.

For non-coding knowledge work such as research or document creation, Anthropic points to Claude Cowork instead.